**`/skills`: size limits for saving to a Claude account**

`/skills` in Claude Code can save a skill to the user's Claude account. Version 2.1.361, released January 6, 2027, raised the limits on what can be saved: a skill can have up to 2,000 files and 100 MB unpacked. The earlier limits were 200 files and 30 MB.